`io.modelcontextprotocol.traceparent` is the example that Model Context Protocol (MCP) proposal SEP-414 (created 2025-04-25, Final) gives of a key name to avoid. Namespacing the OpenTelemetry trace key this way inside the `_meta` field will break traces and log correlation, according to the proposal. The key is meant to be the plain `traceparent`:

```json
"_meta": {
  "traceparent": "00-0af7651916cd43dd8448eb211c80319c-00f067aa0ba902b7-01"
}
```

SEP-414 cited this kind of differing interpretation as a reason to document the convention in the MCP specification.